**We're adding a "Reconnect your Claude account" button. When should it appear for `user_profile_not_billable`?**

Rarely. In Claude Platform OAuth linked billing (beta), linking the same organization again can fix this `403` in only one situation: you turned off operator-only authentication, so only the customer's own access token can bill them. Even then, first send the request with that token, refreshing the OAuth tokens if it has expired. Offer the button when you hold no refresh token or the refresh returns `invalid_grant`.

Keep it hidden for the other causes, because a new link changes nothing when:

* your request uses the wrong credential
* the customer's organization isn't eligible or has no billing set up
* the cause is something that only Anthropic can see